**SDK or plain HTTP for streaming Claude responses?**

*We keep dependencies minimal, so I'm leaning toward reading the server-sent events from the Messages API directly. What would I be taking on?*

Anthropic advises using the client SDKs for streaming mode. If you build a direct API integration, handling the events becomes your job. A stream response consists of:

1. One `message_start` event.
2. Potentially multiple content blocks. Each has a `content_block_start`, potentially multiple `content_block_delta` events, and a `content_block_stop`.
3. One or more `message_delta` events.
4. One `message_stop` event.

Any number of `ping` events might be scattered among these. Your parser also has to cope with an occasional `error` event, with unknown event types added later, and with a strict tool call's `tool_use` block that stays open without a `content_block_stop`.